**Q: What does "lost to follow-up" actually mean in the protocol template that comes with the clinical-trial-protocol skill?**

The definition is in Section 7.3 of `FDA-Clinical-Protocol-Template.md`, an asset of the clinical-trial-protocol skill in the anthropics/healthcare GitHub repository. The file is a suggested format for Phase 2 and 3 NIH-funded trials run under an FDA Investigational New Drug (IND) or Investigational Device Exemption (IDE) application. It says: "Participants are considered lost to follow-up when they stop reporting to scheduled study visits and cannot be reached to complete all protocol-required study procedures." Both conditions have to hold. The person has stopped coming to scheduled visits, and the study cannot reach them to finish the procedures the protocol requires.